**Values of the `status` field**

The `status` field carries your MCP server's response inside each `request completed` line that a Claude Enterprise MCP tunnel's proxy logs. After a test tool call, interpret it this way:

- `200` or `202` at the time of the request: the tunnel works.
- `401` before sign-in: normal.
- `404`: the connector URL may have a wrong path.
- Any status other than the first two cases, or no line for the call: trace where the request failed.

On a research preview tunnel, these readings apply on release 3.0.0 or later.